Priya runs a two-person logistics startup and wants a hosted agent that can open shipping logs, search them, run scripts and look things up online. She does not want to write each of those abilities herself, and she worries that a huge log dump will swamp the agent.

Claude Managed Agents, Anthropic's hosted agent harness, includes a prebuilt toolset for this work. One entry turns it on:

```json
{"type":"agent_toolset_20260401"}
```

The toolset contains eight tools, all on by default: `bash`, `read`, `write`, `edit`, `glob`, `grep`, `web_fetch` and `web_search`. Her log worry is handled automatically. When a tool's output exceeds 100,000 characters, which is about 25k tokens, it spills to a file in the sandbox and comes with a truncated preview in place of the full text.